Does a Business Associate Agreement (BAA) with Anthropic create an exception for protected health information (PHI)? It does not for the Claude Platform feature that lets customers' safety data sit in a bucket you or they hold. Acceptance of the terms opens that feature solely to organizations that don't process PHI, with or without a BAA. The feature is Enterprise Frontier Safeguards (EFS), and offering it to your own customers is in beta.